**`addTools()` / `removeTools()` and runnable toolsets (Anthropic TypeScript SDK)**

`BetaToolRunner.addTools()` and `BetaToolRunner.removeTools()`, the `inline-tools-2026-09-15` beta methods for changing tools mid-run, don't work on runnable toolsets such as a browser or computer toolset. Two alternatives exist. You can build a new runner with the toolsets you want, or you can change them with `setMessagesParams()` on a run created with `thread: false`. Note that changing `tools` through `setMessagesParams()` misses the prompt cache.